The engagement census in one prompt-cleanup experiment on a Claude app tallied, run by run, whether the model acted on particular prompt instructions. It found a forced-reasoning ritual fully ignored and a plan-file instruction genuinely obeyed in 17 of 20 runs. All of this text was deleted, and nothing was saved. The finding is sharper than "models ignore dead text," because the scaffolding that the model did obey was also not where the cost lived.